# How to Delete a Project or a Project Document with the Claude Compliance API

The Claude Compliance API offers one deletion call for a whole project and another for an individual project document. Both are described as deletions for compliance purposes.

**1. Read the project first.** This request returns the project's detailed information as a `ProjectRetrieveResponse`:

```
GET /v1/compliance/apps/projects/{project_id}
```

In that object, `deleted_at` holds a timestamp if an end user deleted the project and is null otherwise. For a project whose `is_coordinated` flag is true, meaning that its conversations are remote sessions, `deleted_at` is always null.

**2. Delete the project.** Send DELETE to the same path:

```
DELETE /v1/compliance/apps/projects/{project_id}
```

**3. Check the confirmation.** The reply is a `ProjectDeleteResponse`. Its optional `type` field is the constant string `"claude_project_deleted"`, and `claude_project_id` holds the ID of the project that was deleted. An `id` field also appears and always carries the same value, but it is deprecated, so read `claude_project_id`.

**To act on one document instead,** use the document paths, which take a document identifier:

```
GET    /v1/compliance/apps/projects/documents/{document_id}/metadata
GET    /v1/compliance/apps/projects/documents/{document_id}
DELETE /v1/compliance/apps/projects/documents/{document_id}
```

The first call returns the document's metadata and leaves out the content body. The second retrieves the content and detailed information. The third deletes the document.